**We have a stock Kubernetes 1.28 cluster with ordinary nodes. Good enough for self-hosted Claude Managed Agents?**

No, on both counts. The cluster must run Kubernetes 1.30 or later, so 1.28 needs an upgrade. It also needs three things, each with a Google Kubernetes Engine (GKE) form:

- The Agent Sandbox controller, which on GKE is the Agent Sandbox add-on.
- Nodes that run gVisor, which on GKE means a GKE Sandbox node pool.
- A network plugin that enforces NetworkPolicy, which on GKE is Dataplane V2 or Calico.

Nodes without gVisor don't meet the second item. For the third, confirm that your plugin actually enforces NetworkPolicy. On a cluster outside GKE, the prerequisites differ from the GKE forms listed here.